Turning stakeholder corrections into documentation fixes is the job of a scheduled agent run by Anthropic's data team. Every few hours it looks through stakeholder channels for phrases such as "you're missing the fraud filter," writes a one-line fix for the reference doc concerned, and opens a pull request tagged to that domain's owner. Those corrections also go into the offline eval set of question / answer pairs. "How Anthropic enables self-service data analytics with Claude" (June 2026) calls the process active correction harvesting.